Filtering a Claude API response for a single reasoning block type is a mistake, because a response can carry two. Code that keeps only blocks of type `thinking` discards the second kind, and in a tool loop that leaves the assistant turn incomplete and can return a 400 error. The second kind is the `redacted_thinking` block. Both must go back to Claude with the tool result, unedited and in the order they arrived.